# One file behind four documents: `differentiation.json`

The `k12-lesson-differentiation` skill, published in Anthropic's GitHub repository anthropics/k12-teacher-skills, adapts an existing lesson into tiered versions for students below, at and above proficiency level. Its output is four documents: a teacher plan and three tier documents. All four share a common baseline, a file named `differentiation.json`, which the skill has Claude write at Step 5a on every output path, before any of the documents exists.

The file settles what the set contains. It lists every task, scaffold, answer space, vocabulary item and teacher note, and it fixes the exact wording of anything that turns up in more than one document. This matters because of the skill's rule R6, which calls for the same context and the same core tasks across tiers. With the wording fixed in advance, the plan and the tiers cannot disagree, and R6 holds by construction whichever way the documents are made.

The mechanism is a registry called `shared`. Content that several documents need, such as the standard, the task set, the exit ticket, vocabulary, sentence supports and misconceptions, is entered there once under a key that Claude chooses. A document then pulls it in by reference:

```json
{"type": "from_shared", "key": "exit_ticket"}
```

Since each document points at the same entry, the plan and the tiers cannot drift apart.

A working rule protects this arrangement. The skill tells Claude never to re-type lesson content into a document from memory. Every document is made from `differentiation.json`, and any later change to content goes into that file first.